The baseline run and the validation pass are the two kinds of model-exercising run in Claude API cost optimization. A baseline records where the workload stands before any change, and a validation pass checks the effect of one cost lever. Both call the model, so both are billed as real API usage. Before either starts, its expected cost is stated and explicitly approved. Approval can be given separately for every run, or once as a measurement budget that covers the baseline and the validation passes together.